A spreadsheet-automation vendor lets its worker code run in a locked-down sandbox where network access is limited. One worker asks Claude to classify rows, gets a refusal, and resends to another model with the token attached so that the long prompt won't be charged for caching again. The response is a 400 error:

```text
fallback_credit_token: cannot be redeemed from a sandbox with restricted network access; retry without it
```

The feature at work is fallback credit, in beta with the `fallback-credit-2026-07-01` header, which lets a refused request be retried on another model without paying twice to cache the conversation. Its token can't be redeemed when the retry is sent by code in a sandbox with limited networking. The worker should strip the token and send the retry again.